Each solver agent in the math-olympiad skill, from Anthropic's anthropics/claude-plugins-official repository, returns only its final state and not its intermediate rounds. The return format is:

```
**Verdict**: complete solution | partial result | no progress
**Rounds**: [how many verify→correct cycles]
**Method**: [key idea, one paragraph]
**Detailed Solution**: [full step-by-step, every step justified]
**Answer**: [if applicable]
**Self-verification notes**: [what you caught and fixed; remaining concerns]
```

The solver's prompt states that a correct answer from flawed reasoning is a failure and that gaps must never be hidden.